**FutureHouse and the Information Bottleneck in Biology**

FutureHouse is a small nonprofit based in North America that advances research automation in the life sciences. It uses Claude, accessed through the Claude Platform, to power AI agents that help scientists navigate complex literature, generate hypotheses and accelerate biological discovery.

The organization grew out of a problem that its founders, Andrew White and Sam Rodriques, had met as working scientists. They could spend hours reading papers, or they could concentrate on lab work and miss critical advances. The difficulty grew as biological techniques produced more data and publication volumes rose. Rodriques, who is Co-Founder and CEO, put it this way: "Even if we had all the information we needed to understand how biology works, we wouldn't necessarily know it, because no one has enough time to read and synthesize all the scientific literature." The two founders concluded that AI offered the only viable path to scale the processing of scientific knowledge beyond human limits.

Anthropic's case study of FutureHouse names three consequences of this bottleneck. Graduate students delay their research for literature reviews that last months. Drug development teams repeat approaches that have already failed without knowing that they are doing so. Breakthroughs that would cross disciplines remain undiscovered.

The results reported in the same case study correspond to the first two of those costs. With FutureHouse's Claude-powered agents, researchers completed literature reviews in days instead of months, and drug discovery teams identified promising candidates more efficiently.